A machine learning engineer at a young security firm must choose a language model for a pipeline that will read millions of messy scanner results. A model that is brilliant on one input and sloppy on the next would be a liability, so he looks for what a company in a similar position valued.

Kai, which builds an AI-native platform for autonomous defense, chose Claude after side-by-side tests on representative exposure-management tasks, measuring extraction accuracy, schema compliance, hallucination rate, latency, cost and human cleanup. Damiano Bolzoni, Kai's co-founder and CTO, summed up the result: "What stood out about Claude was its consistency. The combination of analysis, depth, and instruction-following held up." Consistency mattered because at Kai's scale a single model error propagates through the pipeline, leaving a real vulnerability unremediated or an asset misattributed. Kai routes its work across Claude Sonnet and Opus models.